The owner of a home appliance repair business reads his customer feedback report and wants urgent, unresolved support requests counted where he will notice them, not buried among general topics. The review-reputation skill in Anthropic's Small Business plugin addresses this for Zoho Desk, the support desk it can read. Open tickets with priority High belong in the Disputes and tickets count, not only in the theme list, which groups complaints by subject. An urgent open ticket about a missed service visit can therefore appear under a theme and also be counted with disputes and tickets. The skill's example Sources block notes such tickets on the Zoho Desk line too:

```
Zoho Desk tickets            12   — 2 open, priority High
```